**Q: How much work is mapping client task IDs to my backend's job IDs in an MCP server? What do I actually need?**

SEP-1686, the Model Context Protocol tasks proposal created 2025-10-20, lists three requirements:

- Persistent storage for the mapping, typically a simple key-value store.
- Keeping each mapping for the task's keepAlive duration, which governs how long the result is retained.
- Handling mapping lookups when a client asks for task status or retrieves a result.

The proposal rates this as typically minor next to the overall work of integrating a workflow system into MCP. Each entry links one client task ID to an internal identifier, and it can live in a database or key-value store the server likely already uses. SEP-1686 is a historical record of the experimental tasks feature in the `2025-11-25` specification.